Minutes Conversation Memory's listing in the Claude marketplace makes a case for keeping conversation memory on the user's own machine. It says that when a cloud memory tool gets acquired or subpoenaed, recordings held by Minutes "aren't theirs to hand over." It adds that there is no vendor to outlive: because the output is plain markdown, the text-search command `grep` will still work on the user's corpus ten years from now.